**When leaving citations off is not allowed**

A Claude Messages API request may usually send all of its `search_result` blocks, the blocks that hold an application's own retrieved text, with citations disabled, provided they all match. One combination takes that choice away. If the same request lets Claude look things up on the web, then every one of those blocks must have `citations.enabled` set to `true`. The trigger is enabling the web search tool. Blocks that omit the `citations` field fall back to disabled, so code that builds them should set it whenever web search is on.